**From one membership agreement to three hundred**

Staff at a coworking chain usually ask their agent about a single membership contract. At renewal time they upload hundreds. The developer wants speed on the large days without paying for a fleet of agents on ordinary ones.

Every agent in a Claude Managed Agents (beta) workflow run uses tokens. A workflow run is the background program through which an agent puts many agents to work. The system prompt should therefore name the tasks that call for a run and the small tasks the agent does alone:

```text
You review contracts. When you're asked to review more than a few contracts, start a workflow run that reads them in parallel and combines the findings. Review one or two contracts yourself, without a run.
```

After that, create a session as with any agent and describe the work in a `user.message`, which can also ask for a run. Amazon Bedrock lacks the required `multiagent_20261001` type.